An LLM gateway whose model names differ from Claude Code's defaults needs the client to ask for those names, and so does a setup that sends background functionality to another model. Two variables handle this: `ANTHROPIC_MODEL` for the main session and `ANTHROPIC_DEFAULT_HAIKU_MODEL` for background traffic. After setting them, keep Claude Code's built-in model IDs routed at the gateway alongside the new names. Certain background sub-calls ignore the override and still ask for a built-in ID.